Six months is the span Anthropic maps out for taking Claude Cowork from a few early adopters to a whole department. The first month aims to get those adopters, called champions, to adoption Level 1. The second and third months aim for Levels 2-3, with champions authoring skills and putting them on schedules. Months four through six target Level 4 for the department, delivered through shared plugins. These stages are named Evaluate, Pilot and Scale in "Deploying Claude across your organization," which gives every stage its own audience, motion and signal of success.